`actor.api_key_id` ties Activity Feed entries to a leaked Compliance Access Key or Admin API key. Delete the key immediately and rotate downstream credentials it could reach. Then query the Claude Compliance API with `activity_types[]=compliance_api_accessed` and filter in your client, as in this Python check:

```python
def from_leaked_key(activity, key_id):
    actor = activity["actor"]
    return actor["type"] == "api_actor" and actor.get("api_key_id") == key_id
```

Some Compliance API calls, successful ones included, leave no activity. An empty result therefore doesn't show that the key went unused.